WeInc is a connector listed in the Claude marketplace. It makes real websites and publishes them to the internet from inside a Claude chat, and its listing says it serves any kind of business or project. A site made this way can have its own domain, a contact form and online booking, and it can be changed by chatting with Claude. Within the conversation, the sites belonging to the user are displayed as picture cards.